**Keeping `/v1/{endpoint}` paths while paying through Google Cloud Marketplace: how to begin**

A developer may want Claude API endpoints of the form `/v1/{endpoint}` with billing through Google Cloud Marketplace. Getting there means completing account setup first and making the initial request afterward. In the Google Cloud console, the matching option is labeled **Anthropic managed**, and the full product name is Claude Models on Google Cloud (Anthropic managed). Its guide, found at https://platform.claude.com/docs/en/build-with-claude/claude-models-on-google-cloud/anthropic-managed, takes the developer through both stages.